On Tuesday morning, an administrator at an online furniture shop removed an old data center's address from the list of networks permitted to use Claude. By lunch, Claude could still call the order-lookup tools hosted there, and the developer suspected that the edit had not saved.

The delay is expected for MCP tunnels in Claude Enterprise. Anthropic checks the address against the Claude IP allowlist at two moments: when setup runs and when a tunnel client (`tunnel-client`) connects. A tunnel client that is already connected meets an allowlist change at its next connection, and that happens within 24 hours.

The developer can expect the removal to take effect inside that window. At the next connection from the removed address, the tunnel client logs `HTTP 403 Forbidden`, and a setup run from that address fails with 403.